**An error that never left the laptop**

Lena, a mobile developer, sets up a new machine, and her first Claude Code prompt fails. She asks the cloud team to look for the rejected call, and they find nothing.

```text
API Error: Could not load AWS credentials · Could not load credentials from any providers. Check or refresh your AWS credentials and try again.
```

There is nothing to find because no request reached the cloud provider. Claude Code shows `API Error: Could not load AWS credentials` when it can't obtain usable credentials from the AWS credential provider chain, the lookup that supplies AWS credentials on the machine it runs on. The Google counterpart, `API Error: Could not load Google Cloud credentials`, appears when Google application default credentials aren't usable. Lena should run her provider's sign-in command, such as `aws sso login --profile myprofile`, and retry. Before v2.1.267, only the detail text followed `API Error:`.